`POST /v1/organizations/rbac_groups` is the Create RBAC Group endpoint of the Claude API, listed among the beta organization endpoints. A call to it adds a new RBAC Group to the Claude Enterprise tenant, using the name supplied in the request body. Access is limited by plan: only Claude Enterprise organizations can use this endpoint, so other kinds of organization cannot create RBAC Groups through it.